# How to start a bond analysis with `/analyze-bond-rv`

The `/analyze-bond-rv` command belongs to the partner-built LSEG Financial Analytics Plugin in the anthropics/financial-services GitHub repository. Its front matter describes the task and the expected arguments:

```yaml
---
description: Analyze a bond's relative value vs yield curves and credit spreads with scenario stress testing
argument-hint: "<ISIN, RIC, or CUSIP> [vs benchmark]"
---
```

**Prepare the inputs.** The command tells Claude to ask for three things, and only the first is required.

- Provide one or more bond identifiers. An ISIN, a RIC or a CUSIP is accepted.
- Name a benchmark bond if you want a comparison.
- Give a valuation date if you need one. Without it, the date defaults to today.

**Expect pricing next.** With the identifiers in hand, the command directs Claude to call the `bond_price` tool. From the result it extracts the clean/dirty price, yield, duration, convexity, DV01 (the price sensitivity to a one basis point yield move) and currency. A benchmark bond, when you supplied one, is priced as well.

**Follow the remaining steps.** Gathering identifiers and pricing are the first two of six steps. The third fetches the risk-free yield curve through `interest_rate_curve`, and the fourth fetches the credit spread curve through `credit_curve`. Step five runs scenario analysis with `yieldbook_scenario`. In the sixth and last step, the results are synthesized into a report.